The evaluator-optimizer workflow, in which one agent generates content and another evaluates it in a loop, rests on what Anthropic calls its key insight: generation and evaluation are different cognitive tasks. Anthropic's article "Common workflow patterns for AI agents—and when to use them" (March 5, 2026) says that separating the two lets each agent specialize. The generator concentrates on producing content, while the evaluator concentrates on applying consistent quality criteria.